Which setup file should guide a repair when more than one is at hand? In the Enterprise Frontier Safeguards (EFS) beta, look at the IAM roles of your customer-owned Amazon S3 bucket. Some setups have to be brought back as the same setup, using the file that was actually deployed as the reference, and shouldn't be moved to any other file. You can recognize them by roles that carry fixed names, such as `anthropic-efs-ingest`.